An engineer at a language school wants a Linux bot that notes who enters a class, who leaves, and whose camera or microphone state changes, and he keeps mixing up the parameter types. The `BotDelegate` class in the Zoom plugin's Linux Video SDK example, "Session Join Pattern", declares four user event callbacks from `IZoomVideoSDKDelegate`:

```cpp
virtual void onUserJoin(IZoomVideoSDKUserHelper* pUserHelper, 
                       IVideoSDKVector<IZoomVideoSDKUser*>* userList) override;
virtual void onUserLeave(IZoomVideoSDKUserHelper* pUserHelper, 
                        IVideoSDKVector<IZoomVideoSDKUser*>* userList) override;
virtual void onUserVideoStatusChanged(IZoomVideoSDKVideoHelper* pVideoHelper, 
                                     IVideoSDKVector<IZoomVideoSDKUser*>* userList) override;
virtual void onUserAudioStatusChanged(IZoomVideoSDKAudioHelper* pAudioHelper, 
                                     IVideoSDKVector<IZoomVideoSDKUser*>* userList) override;
```

The first argument follows the kind of event. Joins and departures bring an `IZoomVideoSDKUserHelper*`, video changes bring an `IZoomVideoSDKVideoHelper*`, and audio changes bring an `IZoomVideoSDKAudioHelper*`. The second argument is identical in all four: `userList`, a pointer to a vector of user pointers, so his code handles a list of users and not a single one.